**`name` in Update Environment**

`name` is an optional body parameter of the Claude API's beta Update Environment method, which is called with `POST /v1/environments/{environment_id}`. It sets an updated name for an existing environment. The value is typed as a string or null, and a string must have a minimum length of 1 and a maximum length of 256. A name such as `python-data-analysis` falls inside those limits.